**Q: Can a hook launch an .exe directly, no shell? Claude Desktop on 3P, Windows, no Git.**

Yes. Write the Claude Code hook in exec form, which runs an executable without a shell. Set `command` to the executable's path with no extra quotes. Put the arguments in `args`, or set `"args": []` if there are none.

```json
"command": "C:\\Program Files\\Guard\\guard.exe",
"args": [],
"onFailure": "block"
```

A `.cmd`, `.bat`, or Bash script can't run this way. To refer to the project folder, write `${CLAUDE_PROJECT_DIR}`, braces included. The `onFailure` line is there because a hook that fails or times out otherwise lets the tool call go ahead, and `"block"` stops the call instead.